`Couldn't start Claude Code on <host>` is an error card in Claude Desktop SSH remote sessions, where `<host>` stands for the remote machine that the session connects to. In Claude Desktop 20.12914.0 or later, when that host has no AWS or Google sign-in that fits, the card gives the remedy itself. It names either the command to run on the host or the place where the Google credentials file belongs. The user carries out that step and then selects **Try again**.